Putting a file straight into Claude's context by @-mentioning it became possible in Claude Code 0.2.75, and so did dragging or copy/pasting image files into the prompt. For people who wanted to run an MCP (Model Context Protocol) server as a one-off, that release supplied a command that takes a file path: `claude --mcp-config <path-to-file>`.